**Q: My team committed a `sparsePaths` list with packages I never use. I'll just override it in `settings.local.json` with a shorter list. That works, doesn't it?**

It doesn't. Claude Code merges `worktree.sparsePaths` lists across settings scopes, so your `.claude/settings.local.json` can add directories to the committed list but cannot take any away.

The setting controls which directories are checked out when Claude Code creates a git worktree. Paths that everyone working in the directory needs belong in the committed `.claude/settings.json`, while extras just for you go in the local file. If the team lists `.claude`, `packages/api`, and `packages/shared`, this local file adds a fourth directory:

```json
{
  "worktree": {
    "sparsePaths": [
      "packages/web"
    ]
  }
}
```

Your worktrees then contain all four directories.